# Design note: a shared Claude Code configuration for our Agent Platform gateway

**Context.** Developers run Claude Code through our LLM gateway, the proxy that forwards their requests to Google Cloud's Agent Platform. We want everyone on the same model versions, and this note records which variables the shared configuration carries.

**Layer 1: the route.** Five variables are distributed, shown in PowerShell form:

```powershell
$env:ANTHROPIC_VERTEX_BASE_URL = "https://llm-gateway.example.com/vertex"
$env:ANTHROPIC_VERTEX_PROJECT_ID = "your-gcp-project-id"
$env:CLAUDE_CODE_SKIP_VERTEX_AUTH = "1"
$env:CLAUDE_CODE_USE_VERTEX = "1"
$env:CLOUD_ML_REGION = "us-east5"
```

Our project ID and region replace the sample values. Both appear in the request path that the gateway receives from Claude Code, so they must be correct on every machine.

**Layer 2: version pins.** Pinning works the same with a gateway in the path. We set `ANTHROPIC_DEFAULT_OPUS_MODEL`, `ANTHROPIC_DEFAULT_SONNET_MODEL` and `ANTHROPIC_DEFAULT_HAIKU_MODEL` to the model IDs we have chosen. One consequence is accepted knowingly: defining the Haiku pin also shifts background work, session titles among it, onto the pinned Haiku model.

**Layer 3: capability declarations.** A pinned ID might be unknown to the Claude Code version that a developer has installed. Extended thinking, effort levels and similar features can then stay switched off for that model. Where this happens with the Opus pin, the configuration declares the model's abilities in `ANTHROPIC_DEFAULT_OPUS_MODEL_SUPPORTED_CAPABILITIES`. The Sonnet and Haiku pins have counterpart variables for the same job.

**Maintenance.** Whoever changes a pin in layer 2 checks whether the Claude Code versions in use recognize the new ID, and updates layer 3 if they don't.